You exported `1` in your shell on Claude Code v2.1.326 or later, yet `host.name` and `host.id` still don't reach your OpenTelemetry backend. One cause is timing: a value set after the session began isn't seen, because it is read only at startup, and a new session fixes that. Another is a `0` in a user or managed settings file, which wins over the shell and over lower-precedence files. Edit that `0`, going through your administrator when it's managed. Both checks concern `OTEL_RESOURCE_INCLUDE_HOST`.